**We sell show tickets and I'm new to all this. I assume a "commerce agent" covers more than retail shopping carts, so something like ours would count?**

It would. Anthropic's commerce agents guide, dated September 2, 2026, defines a commerce agent as "an agent that simplifies buying and selling across an online catalog," and seats held for a show are one of its examples.

The guide describes two kinds. Consumer-facing agents search, compare, substitute and assemble the order, which could be a retail cart, a travel itinerary, a mobile plan change, or those held seats. Business-facing agents work on the selling side: they answer questions about sales, run promotions and campaigns, and manage inventory and pricing.